A contractor has inherited a museum's iPhone app with a Zoom Virtual Agent chat built in. The existing code relies on an old command for opening links, and he has to decide whether to build on it, delete it, or leave it as a backup.

The command is `openURL`, and the `virtual-agent/ios` skill in the partner-built Zoom plugin, from Anthropic's knowledge-work-plugins repository, calls it deprecated. One of the skill's hard guardrails reads: "Keep deprecated `openURL` command support as fallback only."

That points to the third choice. Support for `openURL` can stay, but it should not be the main path. The skill's integration model puts URL behavior in navigation delegates instead, which open a link `in-app`, in `SFSafariViewController`, or in the system browser. He should move the primary link routing there and demote `openURL` to a fallback.